**What `api.wif.tokenFile` changes in the chart**

`api.wif.tokenFile` takes a file path, and Anthropic's Helm chart for Claude Platform MCP tunnels (research preview) copies that path into `ANTHROPIC_IDENTITY_TOKEN_FILE`. The setup component then reads its OIDC token from the file, in place of the Kubernetes ServiceAccount token that the chart projects by default. It suits tokens issued by another identity provider, for example SPIFFE, Vault or a cloud-SDK sidecar. Mount the token using `setup.extraVolumes` and `setup.extraVolumeMounts`, and give this value the mount path.